A publisher of tabletop game rulebooks wants a model that can read a whole product line in one request and write long revised chapters, and its developer needs numbers for the budget. Claude Sonnet 5 is a candidate for that job. Anthropic launched it on June 30, 2026 as the next generation of the Sonnet family, and requests select it with the model ID `claude-sonnet-5`.

Its context window holds 1M tokens, which determines how much rulebook material fits in a request. Output can run to 128k tokens at most, which sets the ceiling for a rewritten chapter. The price is $2 / $10 USD per MTok (million tokens). That figure began as introductory pricing, and Anthropic made it the standard price on August 10, 2026, so the developer can budget with it as the regular rate for Claude Sonnet 5.